A man who sells handmade leather wallets opens a freshly generated post. The layout looks professional, but there are blank white rectangles where the wallet photo and the headline belong. He saw no error message and wants to know what went wrong.

The gotchas file of the canva-creator skill, in Anthropic's small-business plugin, describes this failure. Canva autofill is the step that fills a template's fields with supplied text and images. According to the file, autofill silently renders empty placeholders in two cases: when a field's value is missing, and when the `asset_id` it references doesn't exist. The result is a polished template with white boxes in place of the product photo and headline.

Because nothing flags the problem, the skill has Claude confirm that every autofill field has a value before generating any design.